**Which plugin holds the Claude Data certified queries?**

A Claude organization keeps its Claude Data certified queries in a chosen plugin, and that choice can be made, changed or cleared. Anthropic's Compliance API feed, `GET /v1/compliance/activities`, reports the plugin before and after as tagged ID strings instead of booleans. Clearing the choice leaves `current_value` null. A null in `previous_value` is ambiguous, since it covers both the case of no earlier plugin and the case of an unrecorded ID. The `ClaudeOrganizationSettingsUpdated` activity labels this update `claude_data_certified_queries_plugin_id`.